**We just started looking at Claude Meetings. If an admin changes whether Claude can sit in on calls with clients, does that show up as the same log entry as turning the feature on?**

No, each setting has its own update type in the Compliance API's activity feed, `GET /v1/compliance/activities`. The type `claude_meetings_enabled` records a change to the Claude Meetings setting itself, which lets members add Claude to their meetings. The type `claude_meetings_external_guests_enabled` records a change to the setting that lets Claude join meetings that include people from outside the organization, which is the one relevant to client calls.

Look for either string in the `updates` array of a `ClaudeOrganizationSettingsUpdated` activity. Each entry has optional `current_value` and `previous_value` fields holding a boolean or null.